**Q: I'm designing error handling before we adopt Claude Fable 5. Is safety screening done only up front, and how does a declined request show up in the Messages API?**

Screening happens at two points. At its June 9, 2026 launch, Claude Fable 5 ran safety classifiers on the incoming request and also during response generation, so a decline could come before any output or while the answer was being written. When a classifier declined a request, the Messages API signaled it through the stop reason:

```
stop_reason: "refusal"
```

Your handler should check for that value. On cost, a request refused before any output was generated was not billed.